**`IBOAdminEvent::onHelpRequestReceived`**

`onHelpRequestReceived(strUserID)` is a callback on `IBOAdminEvent`, the event listener for the breakout room Admin role in the Zoom Windows Meeting SDK. It delivers the ID of a user asking for help. The admin can respond in two ways through `IBOAdmin`: `JoinBOByUserRequest(strUserID)` joins that user's room, and `IgnoreUserHelpRequest(strUserID)` dismisses the request. In the Zoom plugin example from Anthropic's knowledge-work-plugins repository, the join call is active and the ignore call is commented out.

```cpp
void onHelpRequestReceived(const zchar_t* strUserID) override {
    // Option 1: Join their room to help
    m_admin->JoinBOByUserRequest(strUserID);
    
    // Option 2: Ignore the request
    // m_admin->IgnoreUserHelpRequest(strUserID);
}
```